An average cost of $0.0004 per request, a 95th percentile response time of 1.61 seconds and 89.01% accuracy were the three results reported for one system built on Claude. That system was a request routing example, which is a classification task. The figures appeared with identical values in the generated answer and the reference answer of an evaluation in the Claude Cookbook guide "Retrieval augmented generation", published July 2, 2024.